**Stuck or unstoppable sessions and their missing addresses**

Three symptoms in Claude Managed Agents (beta) on the first-party Claude API can trace back to rejected addresses. A session that remains paused may be waiting on a server whose tool results or approvals are refused. Queued or stalled sessions can result when self-hosted sandbox workers, or the sandboxes those workers launch, are refused. A session that runs on because nobody can interrupt it points to the person or script responsible for stopping agents. Each case arises when an address is left off the organization's IP allowlist, a beta feature.